**The `usage` block and the cost of a Claude API call**

The `usage` block in every Messages API response holds the exact token counts that you are billed for:

```json
"usage": {
  "input_tokens": 780,
  "output_tokens": 41
}
```

Those two counts give the cost of the call. Multiply `input_tokens` by the Claude model's input rate, multiply `output_tokens` by the model's output rate, and add the results. Both rates are given per million tokens, where a token is a piece of the text that the model processes.